**Q: Our OpenTelemetry destination in the Claude API is showing as disabled, and nobody on the team remembers touching it. How can I tell whether one of us did it or the API did?**

Look at the disabled reason, typed as `TelemetryDestinationDisabledReason`. It takes one of four values. The value `caller` means that a caller disabled the telemetry destination. The other three, `sustained_failure`, `invalid_address` and `redirect`, mean that the Claude API disabled it automatically, and the value names the API's reason. If your destination shows `caller`, a request disabled it. If it shows one of the other three, the API did.